**I assumed the Task 1 research report in the initiating-coverage skill leads with risks, since that's what investors worry about. Is that right?**

No, risks come last. In the initiating-coverage skill from Anthropic's financial-services repository, the Task 1 Company Research report has nine sections in a fixed order:

1. Company Overview
2. Company History
3. Management Team
4. Products & Services
5. Customers & Go-to-Market
6. Industry Overview
7. Competitive Landscape
8. Market Opportunity (TAM)
9. Risk Assessment

TAM stands for total addressable market. The first five sections describe the company itself, the next three cover its industry, competitors and market, and Risk Assessment is the ninth and final numbered section.